To follow one Model Context Protocol (MCP) proposal, a solutions architect called Dmitri has been pasting its text into a private document every week and comparing the copies by eye. He also searches several places for the debate around it.

The file-based workflow from SEP-1850, accepted on 2025-11-28, makes that habit unnecessary. Each SEP (an MCP proposal) is a markdown file kept in version control alongside the specification itself, so Git's built-in review tooling, history and searchability apply to it. All discussion surfaces in the pull request thread. PR labels are used together with the status written in the file, which makes proposals easier to discover. Dmitri can read the file's Git history to see what changed, open the pull request to read the arguments, and filter pull requests by label to find SEPs at a given stage.